"One order exception came in, five agents reacted, and I can't tell who did what first." The on-call engineer at an online grocer has spent an hour trying to reconstruct a wrong refund in a system where agents trigger each other through events.

That difficulty is a stated weakness of the message bus pattern, where agents publish events and a router delivers them to subscribers. In "Multi-agent coordination patterns" (April 10, 2026), Anthropic explains that the flexibility of event-driven communication makes tracing harder. When a single alert sets off a cascade of events across five agents, understanding what happened requires careful logging and correlation. Debugging is harder than following an orchestrator's sequential decisions, meaning those of a lead agent that plans and delegates the work. For the grocer's team, the remedy is to log the events and correlate the ones belonging to the same cascade.